A freelancer setting up his first Windows video project gets 1002 on one machine and 1003 on another. He suspects his credentials but cannot tell the two problems apart.

In the Zoom Video SDK for Windows, the `ZoomVideoSDKErrors` enum keeps authentication errors in the 1000+ range:

```cpp
// Auth errors (1000+)
ZoomVideoSDKErrors_Auth_Error = 1001,
ZoomVideoSDKErrors_Auth_Empty_Key_or_Secret = 1002,
ZoomVideoSDKErrors_Auth_Wrong_Key_or_Secret = 1003,
ZoomVideoSDKErrors_Auth_DoesNot_Support_SDK = 1004,
ZoomVideoSDKErrors_Auth_Disable_SDK = 1005,
```

The names separate his cases. Code 1002 names an empty key or secret, and 1003 names a wrong one. Code 1001 is `Auth_Error`, while 1004 and 1005 are `Auth_DoesNot_Support_SDK` and `Auth_Disable_SDK`. He found the five values in the Windows API reference bundled with the partner-built Zoom plugin.